**How the Kotlin LSP plugin activates**

Kotlin LSP activates automatically in Claude Code when the work involves Kotlin files, provided that the Kotlin LSP CLI has been installed first. That CLI is installed with the following command and requires Java 17+:

```
brew install JetBrains/utils/kotlin-lsp
```

While active, the plugin provides code suggestions, error diagnostics and refactoring capabilities as development proceeds.